**I'm on a Windows laptop and do all my dev work inside WSL. Will `claude --chrome` work from there?**

That setup isn't supported. Windows Subsystem for Linux (WSL) is one of the environments where Claude Code's Chrome integration, the feature that lets Claude automate your browser through the Claude in Chrome extension, is unsupported. Having the right plan and a current extension doesn't change that.

If you try it from a different environment, check the other unsupported setups too. The integration isn't supported with API key authentication, with a long-lived `claude setup-token` token, or through third-party providers like Amazon Bedrock, Google Cloud's Agent Platform, or Microsoft Foundry. It needs a `/login` sign-in on a Pro, Max, Ultra, Team, or Enterprise plan.